After downloading a published lung dataset, a postdoc sees decimals throughout the main matrix and suspects that the authors had already normalized it. He wants to use scvi-tools, which needs integer counts. The data preparation reference in the scvi-tools skill of Anthropic's Bio-Research plugin says that when `adata.X` appears normalized, the raw counts should be looked for elsewhere in the AnnData object, and it names two places.

The first is `adata.raw`. If it exists, `adata = adata.raw.to_adata()` switches to those raw counts. The second is a layer named `counts` in `adata.layers`. If that layer is present, it is specified later in the `setup_anndata` call that registers the data for the model.

```python
if hasattr(adata, 'raw') and adata.raw is not None:
    print("Found adata.raw")
    adata = adata.raw.to_adata()

if 'counts' in adata.layers:
    print("Found counts layer")
    # Will specify layer in setup_anndata
```